**Where does the Claude Tag workspace list put the specific reason for a failure?**

*My call to list our Slack workspaces failed, and the HTTP status alone doesn't tell me much. Is there a more precise code somewhere?*

Yes. List Slack Workspaces, the beta Claude API method at `GET /v1/organizations/claude_tag/slack_workspaces`, returns the set-up Claude Tag Slack workspaces that an organization owns. When it fails with one of its own documented errors, the code is in the response body at `error.details.error_code`. Parse the JSON, open `error`, then `details`, and read `error_code`. A value you might find there is `api_key_scope_missing`. The method can also return the general HTTP errors that any Claude API method can return, so your handler should cover those as well.